# Incident review: a restarted Python tool runner whose history the API refused

**Summary.** A report-building agent used the beta tool runner in the `anthropic` Python SDK with `stream=True`. A tool input arrived as JSON that could not be parsed, a `ValueError` was raised during iteration, and the recovery code started a new runner. The Claude API rejected the new runner's request.

**Why a new runner was involved.** Starting over with a fresh runner was correct. A consumed runner cannot be iterated a second time, and the Python runner exposes no `params` read. Recovery therefore depends on a mirrored history, a message list that the application builds while it iterates.

**Cause.** The mirror stored assistant turns only. Earlier turns that ended in `tool_use` had no matching `tool_result` user turn, and the API rejects a history in which a continued turn lacks its tool-result half.

**A rejected first fix.** One patch appended `runner.generate_tool_call_response()` after every turn. That method executes the tools, so it must never be called for a turn whose `stop_reason` is something other than `tool_use` or `pause_turn`.

**Accepted fix.** For each stream the runner yields, the code now takes the final message, appends it, checks the stop reason, and only then collects tool results:

```python
message = stream.get_final_message()
history.append({"role": "assistant", "content": message.content})
if message.stop_reason not in ("tool_use", "pause_turn"):
    break
tool_results = runner.generate_tool_call_response()
if tool_results is not None:
    history.append(tool_results)
```

The `None` test covers `pause_turn`, because a paused turn has no `tool_result` turn to append.